Turning context that is already connected to Claude into an on-brand slide deck, without leaving Claude, is the job one marketplace plugin claims for itself. Its listing puts the offer this way: "Build on-brand decks directly from Claude, pulling from the context you’ve already connected." The plugin making this claim is Pitch, listed at claude.com/marketplace/plugins/pitch.